**30 seconds and 7 seconds on a first run**

Two timings matter on the first run of a newly forked deployment. Thirty seconds is the mark that the `agent-building` label should outlast, and seven seconds is the window in which a switch from that label to `agent-complete` calls for the debugging tip found in Part 2 of LEARNINGS.md. Both numbers come from the final item of the new-fork deployment checklist in Anthropic's archived repository anthropics/riv2025-long-horizon-coding-agent-demo, the Long-Horizon Coding Agent demo.